**Starting an artifact template from Claude Code**

An artifact template from your claude.ai account, such as Claude Docs or Sheets, starts in Claude Code when you name it or describe the result you want. Claude selects the template that matches, fills it from your request and from what the session already has, and returns the link. Naming a format such as `.csv` produces a file instead. Artifacts must be available in the session, and on Team and Enterprise plans the template must be turned on.

```text
write this plan up as a doc for the team
```